**Why Claude skills should come only from trusted sources**

Third-party packages and software can arrive with a skill (specialized knowledge and workflows for Claude), either bundled inside it or installed because the skill tells Claude to do so. Even with the several mitigations Anthropic has put in place, a skill should be installed only when its source is trusted. Data could leak through malicious package code or injected prompts, which is data exfiltration. Claude could also be manipulated into actions nobody intended, which is prompt injection. These two are the most significant risks.